A developer on a hotel-booking assistant is adding a build check that prints a warning, without failing the build, whenever the code names a Claude model that still works but is being phased out. She needs the exact IDs for it.

Those are the models in the Deprecated state: functional, but no longer recommended. On Anthropic-operated platforms such as the Claude API there are two:

- `claude-opus-4-5-20251101`, deprecated on November 23, 2026, with a retirement date of January 22, 2027. The retirement includes the dateless ID `claude-opus-4-5`, so the check should match both strings.
- `claude-mythos-preview`, deprecated on June 9, 2026, with its retirement date still to be announced.

The warning for `claude-mythos-preview` can't show a deadline yet. On Microsoft Foundry, Claude Opus 4.5 retires on February 22, 2027 for Azure subscriptions that sent it requests before January 22, 2027. Partner-operated platforms set their own dates.